Claude's script has paused because it asked your application to run `query_database`, and the request's `tool_use` block has the `id` `toolu_def456`. For the script to continue, it needs the rows. In the Claude API's programmatic tool calling (tools invoked from code, requiring `code_execution_20260120` or newer), you deliver them in a message with role `user`:

```json
{
  "role": "user",
  "content": [
    {
      "type": "tool_result",
      "tool_use_id": "toolu_def456",
      "content": "[{\"customer_id\": \"C2\", \"revenue\": 38000}]"
    }
  ]
}
```

The matching ID ties the answer to the request, and the running code receives the `content`. The block that does this job is `tool_result`.